Which customers are eligible for zero data retention is a question that Claude Platform's User Profiles documentation handles on a dedicated page, `check-eligibility`. User Profiles, the feature for attributing requests to profiles, also has rules stated for each cloud platform. A developer who reaches Claude through a cloud platform finds those rules on the page called `platforms`.